A new hire changes `services/billing/README.md` and is puzzled. The billing folder has its own approval rules, yet the requirement on her pull request comes from the repository-wide ones.

Claude Approvals picks a deciding policy file for each changed file. It walks up from that file's directory and stops at the first `.claude/approvals.yml` that is enforcing, covers the changed file, and contains a rule with a `verdict` key that applies to that file.

In her repository, `services/billing/.claude/approvals.yml` has one rule, with `paths: ["api/**"]`, which matches only files under `services/billing/api/`. The README isn't among them, so the walk continues up to the enforcing root policy file, whose `"**"` rule matches every file. A nearer file set to `mode: observe` would be passed over as well.